Leila runs a mobile agency and would rather have style problems raised before a file is changed than cleaned up afterward. She wonders how a Claude Code plugin can ask for that check at edit time.

The made-up `code-quality` plugin, the standard example in plugin-dev's plugin-structure skill (anthropics/claude-plugins-official), does it with a `PreToolUse` hook in `hooks/hooks.json`:

```json
"PreToolUse": [
  {
    "matcher": "Write|Edit",
    "hooks": [
      {
        "type": "prompt",
        "prompt": "Before modifying code, verify it meets our coding standards from the code-standards skill. Check formatting, naming conventions, and documentation. If standards aren't met, suggest improvements.",
        "timeout": 30
      }
    ]
  }
]
```

The matcher is `"Write|Edit"`, the type is `"prompt"` and the timeout is 30. The prompt tells Claude to check formatting, naming conventions and documentation against `code-standards`, the plugin's skill of coding rules, before modifying code. Where the standards aren't met, it asks Claude to suggest improvements.